Section 6.1.2 of the FDA Clinical Protocol Template, part of the anthropics/healthcare clinical-trial-protocol skill, asks writers to address dose modifications for specific abnormal laboratory values of concern or other adverse events (AEs) known to be associated with the planned study intervention. If appropriate, a dose de-escalation schema with intervention modifications is provided as well. Reasons for withdrawal of participants are not restated in 6.1.2; the writer cross-references the relevant sections instead.